An accountant who keeps books for several small restaurants learned that the accounting link he relies on in Claude is being phased out. A client who does her own bookkeeping asked him what each of them should do about it.

The listing for the "[Retiring] Intuit QuickBooks" connector in the Claude marketplace spells out the steps. First, connect a replacement: Intuit QuickBooks, or Intuit Accountant Suite [Beta] for accountants. Second, move automations and skills over to it. Third, disconnect the retiring connector.

The accountant chose Intuit Accountant Suite [Beta], and his client connected Intuit QuickBooks. The move is necessary because the old connector leaves the directory on Dec 22, 2026 and stops working in January 2027; following these steps is how users keep using QuickBooks in Claude.